`Plugin is now active.` at the end of a Claude Code plugin install summary means you can use the plugin in the current session. Sometimes a note beginning `Its bundled MCP server needs` follows that line. In that case the MCP server shipped with the plugin can't start until you set its options: run `/plugin`, select the plugin on the **Installed** tab, and choose **Configure**.